**Building a general-purpose agent on MCP servers**

When an agent cannot know in advance what a user will ask for, it can begin with only a minimal group of always-on Model Context Protocol (MCP) servers and add connections to others as the need arises. General-purpose agents are in exactly this position. The pattern that suits them particularly well is dynamic server management, in which the host keeps a registry of available servers and connects to them on demand.